**Should a reconcile loop resend when the list looks stale?**

*My controller updates a Claude workspace's rate limit, lists it, sees the old number and sends the update again. Sensible?*

Drop the immediate resend. A list request made right after an update may not show the change yet, while the update's own response already includes it. Treat that response as your confirmation.

Enforcement has a separate delay: a change made through the Rate Limits API takes effect within about an hour, and until then the workspace's requests are limited by the previous values. Traffic still hitting the old cap during that window doesn't mean the update failed.

Repeating a request is safe because each entry sets or clears an absolute value, but it overwrites anything someone else changed in between on the limiter types it names. Claude Platform on AWS doesn't support these updates.